IP allowlisting (beta) for Claude Platform and Claude Enterprise organizations works with public addresses only. Anthropic compares the public IP address of each covered request with the organization's list, so the right values to enter are the addresses from which traffic exits your network. Private ranges, `10.0.0.0/8` for example, are not what the list is for and should be left off.